**Which Slack account an event is attributed to**

When a Slack message delivered to a remote session is edited or deleted, the Claude Compliance API transcript names the message's author as the account behind that event. The account is given by its Slack user ID in `user_id`. Most such accounts belong to people, though the bot user of a Slack app also has a user account and can appear in the same form. In the remote session messages response, this attribution is the `sender` object with `type` set to `slack_user`, found inside a `delivery` of type `poll_event`.